While reviewing a colleague's provisioning script, Mei notices that it never says anything about geography: not where data is stored, and not where requests to Claude may run. She wants to write down in the runbook what the team gets when nothing is specified.

The script calls the Claude API's Create Workspace endpoint (`POST /v1/organizations/workspaces`, in the beta organization API), where geography is controlled by the optional `data_residency` object. When that object is omitted, data storage is in the US, all inference geos are allowed, and requests that don't name a geo use `"global"`. Leaving it out gives the same values as sending:

```json
{
  "name": "Analytics",
  "data_residency": {
    "workspace_geo": "us",
    "allowed_inference_geos": "unrestricted",
    "default_inference_geo": "global"
  }
}
```

Mei notes in the runbook that `workspace_geo` cannot be changed after creation.